Semantic search differs from traditional keyword-based search because it can find conceptually related content even when the exact words don't match. That matters in a RAG (retrieval-augmented generation) pipeline for Claude, where chunks of a document are selected to answer a question. Take the question "How many bugs did engineers fix this year?" A medical chunk may contain the word "bug", while a software chunk uses the wording "infection vectors". Semantic search works from meaning, captured in text embeddings (numerical representations of a text's meaning), rather than from shared words.